**FutureHouse in Stages: Origins, Building Blocks and Plans**

The stages below, drawn from Anthropic's case study of FutureHouse, run from the founding to the plans stated at the time of publication.

**Founding.** Andrew White and Sam Rodriques, the Co-Founder and CEO, started FutureHouse after living through information overload in biological research. Rodriques observed that all the information needed to understand biology could exist without our necessarily knowing it, since nobody has the time to read and synthesize the whole literature. They saw AI as the only viable way to scale knowledge processing past human limits.

**Predecessors.** Two of the agents have an earlier history. The ChemCrow project became the basis for Phoenix, an experimental chemical informatics agent for drug discovery and materials research, which links to chemistry databases for molecular prediction and synthesis and includes safety tools intended to keep molecules non-toxic and feasible to produce. The agent once called "Has Anyone" is now Owl, which checks whether a research idea has precedent and, according to FutureHouse's Skarlinski, emphasizes recall by searching across fields.

**Model selection.** FutureHouse tested numerous AI models on its LAB-Bench benchmark and then picked Claude, citing its recognition of uncertainty, contextual understanding and transparent reasoning.

**Plans.** Skarlinski said, "Our next frontier is taking experimental data as it's generated and analyzing it as part of the agentic loop." The vision included automating code generation, data visualization and hypothesis refinement, and it required advanced multimodal capabilities for understanding scientific graphs and processing experimental data. FutureHouse also planned to make the platform publicly accessible, with usage limits for individual researchers.